**Turning a Claude Code skill off for a comparison run**

Comparing results with and without a skill requires a second run in which the skill is absent, and the method in Claude Code depends on where the skill comes from. When the skill comes from a plugin, `claude plugin eval` handles it by running everything again without loading the plugin. When the skill is personal or belongs to the project, an entry such as `"deploy": "off"` under `skillOverrides` in your settings does the job. Skills from plugins installed from a marketplace aren't affected by `skillOverrides`.